**Q: I ran this and figured my existing login would follow along to the new workspace:**

```bash
ant profile set workspace_id wrkspc_01... --profile other-ws
```

**But the `ant` CLI still can't see that workspace's resources. Did the command fail?**

What you're seeing is expected. Setting `workspace_id` records the target workspace in the profile's config, but it does not rebind credentials that were issued earlier. A token from an interactive `ant auth login` is scoped to the workspace it was issued for, and the CLI can only see Claude API resources belonging to that workspace. Your stored token therefore still belongs to the old one. Sign in again with `ant auth login --profile other-ws` to mint a token for the new workspace, then check `ant auth status`, which prints the workspace the active token is scoped to.